**The hillclimb on my Claude agent proposed adding a little helper script rather than new prompt text. Is that a legitimate change? I expected instruction edits only.**

It is legitimate. Changes proposed during an eval hillclimb do not have to be prose. A round can add a concrete helper script, a code snippet, or a worked example.

The test is which form guides the model better. When a script, snippet or example would do that better than one more paragraph of instructions, the concrete artifact is the better change and should be written instead. In `/claude-api hillclimb`, the form of the change is chosen freely unless you object. The change still has to fall inside the scope you agreed on, and it must leave your off-limits list untouched.